# Three workflows, three audit results

LEARNINGS.md in Anthropic's riv2025-long-horizon-coding-agent-demo repository (built for the AWS re:Invent 2025 demo and now archived) audits the project's GitHub Actions workflows for hardcoded values. An item marked "must fix" breaks the workflow for any new deployment. Three of the five files came out quite differently.

| Workflow | Must-fix values found |
|---|---|
| `deploy-preview.yml` | Top-level `env.AWS_REGION` of `us-east-1`; `--stack-name canopy-app-stack` in the CDK deploy step |
| `deploy-infrastructure.yml` | Top-level `env.AWS_REGION` of `us-east-1` |
| `issue-poller.yml` | None remaining |

**`deploy-preview.yml`** had the most to change. The stack name belongs to the Canopy demo project, so a project whose CDK stack has another name fails to deploy its preview. The recommended repair adds an `APP_CDK_STACK_NAME` repository variable and reads both values from variables:

```yaml
AWS_REGION: ${{ vars.AWS_REGION }}
```
```yaml
--stack-name ${{ vars.APP_CDK_STACK_NAME }}
```

Its S3 bucket names, CloudFront domain and distribution ID already came from `${{ vars.* }}` and needed no work.

**`deploy-infrastructure.yml`** needed only the region line swapped in the same way. The audit words the rest cautiously: bucket names and role ARNs appeared to use `${{ vars.* }}` or `${{ secrets.* }}` correctly.

**`issue-poller.yml`** had a different kind of defect. Its `check-session-health` job lacked `role-to-assume`, a gap that was identified and fixed in the course of deployment. The `poll-and-trigger` job correctly takes `AUTHORIZED_APPROVERS` from `${{ vars.AUTHORIZED_APPROVERS }}`. The labels `agent-building`, `agent-complete` and `tests-failed` are literal strings, which LEARNINGS.md treats as intentional constants and not as deployment-specific values.